An Organization Admin who prefers the Claude Console can build the Enterprise Frontier Safeguards (EFS) workspace for Claude Platform customers there. The admin ticks **Enterprise Frontier Safeguards**, chooses the company's bucket in each of the two storage settings, and adds a key if the company uses one. Should a question about end users appear, the promptable versus non-promptable test settles it. **No** leads to an application-wide user profile, either picked or created by setup, and creation by setup sends the answer to Anthropic. All of this happens under **Create workspace** on the Workspaces page.